**Worked example: collecting scopes for a Zoom video library tool**

Suppose a developer is planning a tool that uploads training videos to Zoom Video Management, arranges them in playlists and maintains a channel. She looks up each endpoint in `granular-scopes.md`, the granular OAuth scope reference in the oauth skill of the partner-built Zoom plugin (anthropics/knowledge-work-plugins). Each scope below is listed both as written and with `:admin` on the end.

Uploading and browsing come first. Upload file for video management is listed with `video_mgmt:write:file`, and List all videos with `video_mgmt:read:list_videos`.

For the playlist screen she notes four endpoints. Create a playlist maps to `video_mgmt:write:playlist`, List playlists to `video_mgmt:read:list_playlists`, Update playlist to `video_mgmt:update:playlist` and Delete playlist to `video_mgmt:delete:playlist`.

Changing what a playlist contains is covered by different scopes. Add playlist videos maps to `video_mgmt:write:playlist_videos`, List playlist videos to `video_mgmt:read:list_playlist_videos` and Delete playlist videos to `video_mgmt:delete:playlist_videos`.

The channel screen brings in five more: `video_mgmt:write:channel` for Create a channel, `video_mgmt:read:channel` for Get channel details, `video_mgmt:read:list_channels` for List channels, `video_mgmt:update:channel` for Update channel and `video_mgmt:delete:channel` for Delete channel.

Her first release will call only five endpoints: Upload file for video management, List all videos, Create a playlist, Add playlist videos and Get channel details. The plain scopes for that release are:

```
video_mgmt:write:file
video_mgmt:read:list_videos
video_mgmt:write:playlist
video_mgmt:write:playlist_videos
video_mgmt:read:channel
```

The matching `:admin` forms are:

```
video_mgmt:write:file:admin
video_mgmt:read:list_videos:admin
video_mgmt:write:playlist:admin
video_mgmt:write:playlist_videos:admin
video_mgmt:read:channel:admin
```